An equipment maker needs its service manual translated, and the finished text should run to about 250,000 tokens. The developer, using Claude Fable 5.2, keeps stitching chapters together and would prefer one continuous result.

Claude Fable 5.2 has a 128K-token max output on the synchronous Messages API. Longer output exists as a beta on the Message Batches API, which allows up to 300k output tokens with this beta header:

```
output-300k-2026-03-24
```

The supported models are Claude Opus 5.5, Claude Opus 5, Claude Sonnet 5.5, Claude Sonnet 5, Claude Haiku 5.5, Claude Opus 4.8, Claude Opus 4.7, Claude Opus 4.6, and Claude Sonnet 4.6. Claude Fable 5.2 is not among them. For a single 250,000-token translation, the developer picks a supported model such as Claude Opus 5.5, submits the request through the Message Batches API, and includes the header.